**`name` is enough to identify a toolset `configs` entry**

`name` (`Name` in C# and Go) identifies the built-in tool that a Claude Managed Agents (beta) `configs` entry adjusts, and the server infers `type` (`Type` in C# and Go) from it. That makes `type` optional on requests, although every response includes it. Entries that set only `name`, `enabled` and `permission_policy` are valid whether or not `type` is added. This entry omits it:

```json
{
  "type": "agent_toolset_20260401",
  "configs": [
    { "name": "web_search", "enabled": false }
  ]
}
```